**Finding unsupported hardware models before rolling out Claude Desktop on 3P**

Unsupported hardware is best discovered before Claude Desktop on third-party (3P), the managed third-party inference setup of Claude Desktop, goes out broadly. An administrator whose fleet contains, say, six laptop models picks one device from each of the six and tests whether it can run Claude's virtual machine. The tool for that test is the readiness check, a small program that works without being installed and without a sign-in.